An esports match-commentary feed makes many concurrent Claude calls, and its developer long ago added a bridging package so the async client could run over aiohttp. With the upgrade to the `anthropic` Python SDK 1.x under way, the question is whether that line still earns its place.

In 1.x the aiohttp transport ships inside the SDK, so `DefaultAioHttpClient()` works without `httpx-aiohttp`. The `anthropic[aiohttp]` extra keeps its name and installs only `aiohttp`. The requirements can shrink to:

```
anthropic[aiohttp]>=1,<2
```

One condition applies: the `httpx-aiohttp` pin is removed when making `DefaultAioHttpClient()` work was its only purpose. Searching the project for both spellings, `httpx-aiohttp` and `httpx_aiohttp`, shows whether anything else depends on it. `anthropic.DefaultAioHttpClient` itself is unchanged and already based on `httpx2`, the HTTP layer of 1.x.